**Q: I'm planning next quarter and have budgeted a full rebuild of our conversation compaction for Claude's preserved thinking. How do I know whether it's worth it?**

Get a number before you commit, because a rewrite isn't automatically required. Preserved thinking, on models such as Claude Fable 5.2 and Claude Haiku 5.5, invalidates `thinking` blocks whose earlier history was edited. Run your existing harness on your frozen eval inputs with `drop_block` (drop the blocks that fail the check) set in the eval runner's configuration, never in production code. Record `input_transformations` per response and join it to each conversation's score and token usage. That run shows what your current scheme costs. The `compact-2026-09-04` beta offers on-demand compaction in an append-only form, and you evaluate it as one more candidate, measured identically, with that run as the before number.